Someone seeking to become a member of the Model Context Protocol's Progressive Disclosure Working Group is approved by WG Member sponsors. Taking the group into territory beyond its chartered scope, which covers requirements gathering, pattern exploration and proofs of concept, is a different kind of decision: it counts as scope expansion and cannot happen without approval at the Core Maintainer level.